Under progressive disclosure, a Claude API request holds what the task needs and the model fetches everything else, which cuts input-token cost. Techniques that follow the principle include moving a large reference document behind a tool or skill, and using tool search with `defer_loading` on rarely used tools so that definitions load only when needed. Each technique has conditions for skipping it. A document that most calls consult anyway is cheap in the cached prefix, and tool search is overhead until schemas run past roughly 10K tokens.